At a twelve-person marketing agency, the data analyst and the lead copywriter lean on Claude for hours at a stretch, while the other ten open it a few times a week. The owner assumes that helping those two means paying for a bigger tier for all twelve.

The Claude Team plan doesn't require that. It has two seat types, Standard and Premium, and an organization can mix and match them. A Premium seat includes every feature of a Standard seat and adds significantly more usage, which makes it ideal for power users who need extended capacity for demanding workloads.

The owner can assign Premium seats to the analyst and the copywriter and keep the remaining ten members on Standard seats. The two heavy users give up no features in the switch.